**MCP Logging and the user interface**

Logging in the Model Context Protocol (MCP), the feature that lets servers send structured log messages to clients, comes with no prescribed user interaction model. Version `2026-07-28` of the specification leaves implementations free to expose logging through whatever interface pattern suits their needs. The protocol standardizes the messages themselves without mandating how a person encounters them. The same version also marks Logging as deprecated, so new implementations SHOULD NOT adopt the feature.